**Code review: labeling build machines for Claude Desktop SSH telemetry**

The change under review tries to name each remote machine in Claude Code's OpenTelemetry data by adding this line to `/etc/profile` on every machine:

```bash
export OTEL_RESOURCE_ATTRIBUTES="host.name=$(hostname),org.name=Example Organization"
```

**Comment 1: wrong location.** Only login shells read `/etc/profile`. The name would arrive when someone runs `claude` from a login shell, but Desktop doesn't start Claude Code through one, so Desktop SSH sessions would miss it. Setting it on the computer that runs Desktop fails as well, since Desktop doesn't pass the value on. Put it under `env` in the managed settings file on the remote machine, in the block that turns telemetry on.

**Comment 2: no expansion after the move.** In the settings file, Claude Code doesn't expand the value, and `host.name=$(hostname)` arrives as those characters. Write each machine's name out.

**Comment 3: the space.** The variable holds comma-separated key=value pairs limited to US-ASCII, without control characters, whitespace, double quotes, commas, semicolons or backslashes. A space inside a value can make Claude Code leave `host.name` off events and datapoints. Running `/status` in a terminal session on the remote machine shows which value has the space.

Suggested file for one machine:

```json
{
  "env": {
    "CLAUDE_CODE_ENABLE_TELEMETRY": "1",
    "OTEL_METRICS_EXPORTER": "otlp",
    "OTEL_LOGS_EXPORTER": "otlp",
    "OTEL_EXPORTER_OTLP_PROTOCOL": "grpc",
    "OTEL_EXPORTER_OTLP_ENDPOINT": "http://collector.example.com:4317",
    "OTEL_RESOURCE_ATTRIBUTES": "host.name=build-7,org.name=Example%20Organization"
  }
}
```

With this version, Desktop SSH sessions and the CLI on that machine both send `host.name`. It lands in the resource block and, by default, on metric datapoints and events.